**How do I tell whether Claude Tag can reach Linear from my Slack channel?**

Ask Claude in that channel:

```text
@Claude what can you access from this channel?
```

That question is how you check which connections the channel has for Claude Tag, including an issue tracker such as Linear, Jira, or Asana. If the one you need is missing, an admin can add the connection.

The check is worth running before you ask Claude to file a ticket, since filing tickets from a draft is what the issue-tracking connection is for. Drafting a document from Slack content alone needs no connection.